**Q: A colleague told me that, going by the clinical-trial-protocol skill, a generic drug needs no efficacy trial at all. That surprised me. Is she right?**

She is. According to the clinical-trial-protocol skill in Anthropic's anthropics/healthcare repository, an ANDA (Abbreviated New Drug Application) for a generic requires bioequivalence (BE) studies only. It lists two: a single-dose pharmacokinetic (PK) study and, if applicable, a steady-state PK study. Neither efficacy nor safety trials are needed, because the application relies on the data of the Reference Listed Drug (RLD). Treat this as the skill's working summary. Its README says generated protocols do not substitute for professional biostatistician review, FDA Pre-Submission meetings or legal review.